Organizers of a community gardening conference want live captions on the keynote, a stream of it to an outside destination and small discussion rooms afterward. Their developer, Lindiwe, has to find the right entry point for each.

In the Zoom Video SDK for Web, each is a feature client fetched from the `VideoClient`. The Zoom plugin's navigation guide lists what they offer:

- `client.getLiveTranscriptionClient()` offers `startLiveTranscription()`, `stopLiveTranscription()`, `enableReceivingCaption(enable)` and `setSpokenLanguage(language)`.
- `client.getLiveStreamClient()` offers `startLiveStream(url, key)` and `stopLiveStream()`.
- `client.getSubsessionClient()` offers `createSubsessions(names)`, `openSubsessions(rooms)`, `closeAllSubsessions()`, `broadcast(message)` and `getSubsessionList()`, which returns `Subsession[]`.

```js
client.getLiveTranscriptionClient().startLiveTranscription();
client.getLiveStreamClient().startLiveStream(url, key);
client.getSubsessionClient().createSubsessions(names);
```